**Q: Regulatory-legal plugin: can I step out of a matter without closing it?**

Yes. The matter-workspace skill in the regulatory-legal plugin, from the anthropics/claude-for-legal repository, has a `none` subcommand for this:

```
/regulatory-legal:matter-workspace none
```

It tells Claude to set the `Active matter:` line in the practice-level CLAUDE.md, the plugin's practice profile, to `none — practice-level context only`, and to confirm with you. That line is the single record of which client matter is active, so the change detaches you from any matter and leaves you working at practice level only. Archiving is a separate action, performed by `/regulatory-legal:matter-workspace close <slug>`.